# Design note: file handling for a Ruby chart-review tool on the Claude API

This note covers a small Ruby tool that shows uploaded chart images to Claude, inventories stored files, and keeps local copies of files that Claude generates. It uses the Claude Files API through `client.files` in the Anthropic Ruby SDK.

## Asking about an image

No special endpoint is involved in asking about an upload. The tool calls the regular `client.messages.create` and places the file block and the question in the same user message. Because charts are pictures, the block's type is `"image"`; a PDF would use `"document"` with an unchanged `source`. Below, `file` is the object returned by `client.files.upload`.

```ruby
message = client.messages.create(
  model: :"claude-opus-5-6",
  max_tokens: 16000,
  messages: [{
    role: "user",
    content: [
      { type: "image", source: { type: "file", file_id: file.id } },
      { type: "text", text: "Describe this chart." }
    ]
  }]
)
```

## Taking inventory

To see every listed file rather than a single page of results, the tool iterates with `auto_paging_each`, which `client.files.list` supports:

```ruby
ids = []
client.files.list.auto_paging_each { |f| ids << f.id }
```

## Keeping generated files

When Claude has generated a file, the tool stores it with one line:

```ruby
File.binwrite(path, client.files.download(file_id).read)
```

The value of `path` comes from the tool's own naming scheme. The name attached to the downloaded file is deliberately not used as the save location.